**Briefing for reviewing counsel: memos produced by the investigation-memo skill**

*What it produces.* The skill `/employment-legal:investigation-memo` belongs to the Employment Counsel plugin (`employment-legal`) in Anthropic's claude-for-legal GitHub repository. Its input is the investigation log. From that log it drafts the initial version of a privileged investigation memo, and when new data has been added it updates the draft already in place.

*Where the method is defined.* A reviewer who wants to know how the memo is organized or how credibility is assessed should look at a second skill, `internal-investigation`. This reference skill holds the detailed memo structure, the credibility-assessment framework and the update rules. The investigation-memo skill tells Claude to load it before any substantive work begins and to run its Mode 4 (Draft or update memo), which covers both new drafts and revisions.

*How output is labeled.* Everything the skill produces is to be marked PRIVILEGED AND CONFIDENTIAL — ATTORNEY WORK PRODUCT. The plugin's README describes its general approach to such labels by saying that privilege markers are applied conservatively so that nothing waives by accident.

*What remains with the lawyer.* The README states that each output of the plugin is a draft for attorney review, "cited, flagged, and gated," and not a legal conclusion. The plugin reads the documents, finds the issues and drafts the memo, while a lawyer reviews, verifies and decides.